**Claude Code temp paths on Windows**

The temp paths that Claude Code uses on Windows were changed to long names in version 2.1.339 (December 7, 2026). The change applies where `%TEMP%` has a short name, also called an 8.3 name. Hooks and permission rules that name the short path need attention on those machines: they should name the long path too.